The `ServerName:tool_name` format is how an Agent Skill (instructions for Claude kept in `SKILL.md`) should always write the name of an MCP (Model Context Protocol) tool. It joins the MCP server's name and the tool's name within that server using a colon.

```markdown
Use the BigQuery:bigquery_schema tool to retrieve table schemas.
Use the GitHub:create_issue tool to create issues.
```

In these lines, `BigQuery` is the server that provides `bigquery_schema`, and `GitHub` is the server that provides `create_issue`.